**The `result` message in Claude Code `stream-json` output**

The `result` message appears in the event stream that `claude -p --output-format stream-json` writes, one JSON object per line. When it reports success, it holds any final response text, the running cost total, and session metadata. A parser should locate each `result` message by checking its `type` field. A result is not necessarily the end of the stream: another message, such as a task notification, can come after it and start another turn.